The shadow period in Anthropic's oncall-kit changes where the alert-watch routine posts. Normally that routine has Claude triage each new alert and post the diagnosis in the alert's thread. While in shadow, the wording "post ... in its thread" is changed to "post ... in {{#review-channel}}", so diagnoses go to a review channel instead. They are graded daily according to `eval/replay.md`.